Chasing a bad answer from a museum audio-guide generator, a developer remembers that the workspace writes records of its traffic to the museum's own cloud bucket. He plans to download yesterday's objects and read what the model was reasoning about.

That plan fails. Under Enterprise Frontier Safeguards (EFS), a beta Zero Data Retention offering for eligible organizations, the bucket holds Sealed Safety Data. It contains prompts, responses, and model reasoning, but it is encrypted in Anthropic's format, and the customer's team can't read it even in a bucket that the customer owns. The objects won't serve as a debugging log.

The museum does get a choice of encryption key. EFS can encrypt Sealed Safety Data with the customer's own key, which is the recommended option, or with an Anthropic-managed key.